**Decision guide: which path depth answers the question?**

In the Claude Files API and the Claude Skills API, both out of beta, a resource ID can be followed by a further path segment that changes what the request addresses. Start from what you need and pick the depth accordingly.

**You have a file ID.** If you need information about the file, stop at the ID: GetFile is `GET /v1/files/{file_id}`, exposed in the SDK as `retrieve_metadata`. If you need what the file contains, go one segment further to `GET /v1/files/{file_id}/content`, the DownloadFile operation.

**You have no skill ID yet.** Use the collection root. `GET /v1/skills` is ListSkills and shows the skills that exist, while `POST` to the same path is CreateSkill and makes a new one.

**You have a skill ID and care about the skill as a whole.** Stay at `/v1/skills/{skill_id}`. There `GET` returns details (GetSkill) and `DELETE` removes the skill (DeleteSkill).

**You care about the skill's set of versions.** Skills are versioned, and the collection is `/v1/skills/{skill_id}/versions`. Read it with `GET` (ListVersions), or `POST` to it to add a version (CreateVersion).

**You care about exactly one version.** Append the version identifier to reach `/v1/skills/{skill_id}/versions/{version}`. GetVersion reads it with `GET`, and DeleteVersion removes it with `DELETE`.

For skills, then, the two collection paths take `POST` and `GET`, and the two single-item paths take `GET` and `DELETE`.